**Tool methods on a TypeScript computer toolset driver**

A tool method on `BetaAbstractComputerToolset20260801`, the beta class for Claude's computer use tool in Anthropic's TypeScript SDK, is declared `protected override async` and receives two arguments: a `BetaToolsetCallContext` and the call's typed input. Each tool gets one method. `screenshot` resolves to base64 image data with a media type, and `cursor_position` resolves to an `x` and `y` pair. Declare them with method syntax; arrow-function fields are the wrong form. Here `this.display` is your own desktop wrapper.

```typescript
protected override async screenshot(
  ctx: BetaToolsetCallContext,
  input: BetaComputerScreenshotInput
): Promise<BetaScreenshotResult> {
  return { data: await this.display.pngBase64(), mediaType: "image/png" };
}
```